**Turning away gateway requests that lack the organization's settings**

Two gateway additions for admins shipped in version 2.1.340 of Claude Code (December 8, 2026). Audit events began to cover sign-ins and to record every request's IP address and user agent. Admins also gained a way to refuse requests from anyone whose Claude Code has not loaded the organization's settings. That refusal comes from this gateway setting:

```
managed.require_loaded_settings
```